# Deciding whether and how widely to connect Gong to Claude Tag

**Does the connector fit the need?** It fits when people doing go-to-market work want Claude to bring Gong call summaries and deal context into a channel conversation. Claude can do that in every channel that has the Gong connector turned on.

**Is it the kind of integration you have in mind?** The Claude Tag connector for Gong talks to Gong through Gong's HTTP API. If you were looking for an MCP server, this isn't one. It is also separate from any personal connector that a member has on claude.ai.

**Should Gong be available everywhere?** Answer this before you save anything. When an admin adds a service's first credential from the **Claude's connectors** tab, saving it turns it on across all workspaces and channels immediately.

- If all workspaces and channels should have Gong, that default is what you want, and you can save the connector as it is.
- If only some teams should have it, work out where the connector applies first and save it afterwards.

**What should you tell members about conversations already under way?** A thread begun after the connector is added gets it automatically. In a thread that was already open, a member asks Claude to use Gong by name. A sales team in the middle of a long thread about an account can therefore either mention Gong explicitly in that thread or start a fresh one.